The ChEMBL Database is a resource of bioactive drug-like compounds. As the Claude marketplace listing for the ChEMBL Connector describes it, the database is manually curated, and its compounds come with quantitative data of two kinds, binding data and functional data, both against biological targets. Claude gets access to this database through the ChEMBL Connector.